**I want to build something I can talk to out loud, with Claude as the brain. Is there a worked example?**

Yes. The Claude Cookbook has a Python notebook called "Low latency voice assistant with ElevenLabs", published on November 24, 2025. It chains three stages into a pipeline. ElevenLabs speech-to-text turns the user's audio into a transcript, Claude writes a reply to that transcript, and ElevenLabs text-to-speech reads the reply aloud. Claude handles only text in this design, while ElevenLabs does the listening and the speaking. To keep the wait short, the notebook switches to Claude's streaming API, which delivers the reply piece by piece as it is generated, and it times the stages so you can see what streaming gains.